**Files that change although history says interrupted**

A file may be written after a pause request on a self-hosted Claude Managed Agents server, despite an interrupted entry in the session history. Any worker may begin queued writes or commands during the `pausing` state. Commands already executing depend on the worker: sandbox images from the release typically end them immediately, or in roughly 30 seconds given a responsive worker, while other workers may complete them. Verify the effects of the final tool calls, and stop the sandbox yourself.